"Where do the answers come from?" a developer relations lead asks while his team compares documentation tools. His company sells a shipping API that changes often, and he does not want readers told about an endpoint that exists only in some other company's product.

Mintlify's listing on the Claude Marketplace addresses that question. Mintlify is a documentation and knowledge platform, and Claude powers two parts of it: an assistant, which answers readers' questions, and an agent, which drafts and updates pages. According to the listing, the result is that readers get clear answers and the docs keep up as the product changes. The listing also says that every answer and every update stays grounded in the customer's own docs and API specs. By that account, the basis for an answer about his API would be his team's pages and specifications.